Two engineers building a ticket-resale marketplace disagree about where the key that signs their agents' tokens should live. One prefers a mounted file, the other a cloud key service, and as a compromise they plan to configure both.

Self-hosted Claude Managed Agents takes the agent-token signing key from exactly one place, so they have to pick:

- `agent_identity.key_file` is the path of a PEM private key.
- `agent_identity.key_secret` is the name of the secret in their secret manager that holds the PEM private key, written without `secret_store.prefix`.
- `agent_identity.kms_key` points to a key management service. `kms_key.provider` is `aws_kms` or `gcp_kms`, and `kms_key.key` is then required.

The form of `kms_key.key` depends on the provider. With `aws_kms` it is the key's ARN. With `gcp_kms` it is the resource name of one key version. Whichever they choose, `agent_identity.issuer` is needed as well.